The decision memo of the trade-study-report skill in Claude for Manufacturing opens with its answer. In the Recommendation section, the chosen option is stated plainly, in the first line. The Reasoning section then explains why, and that explanation is meant to be "grounded in the scored comparison, not restated from scratch." The scored comparison is the table in which the options are scored against the criteria and ranked by weighted total.